**I was about to paste the ID from AWS Organizations into the EFS bucket Terraform and call the bucket `Claude_Retention`. Good to go?**

Neither value works. In the Enterprise Frontier Safeguards (EFS) setup file, `organization_id` means your Anthropic organization ID, not the AWS Organizations one. Copy it exactly from the Claude Console, or exactly as you were given it. If it differs, Anthropic cannot use the IAM roles.

`Claude_Retention` fails validation because of the capitals and the underscore. `bucket_name` takes 3 to 63 lower-case letters, digits and hyphens, and must start and end with a letter or digit. It also has to match what was registered: use the name you entered in the Claude Console or, if another company registers the bucket for you, the name you gave that company.